**Matching a need to a workflow step in Claude Code**

When Claude needs relevant context about a project, the step that supplies it in Claude Code's recommended workflow is Explore. A plan of action that Claude can measure success against comes from Plan. The exchange in which the user and Claude go back and forth until a final outcome is settled is called Code. Reviewing and pushing the result, which clears the way for the next feature, is Commit. Together these form the Explore, Plan, Code, and Commit workflow.